**If I leave `audience` out of my SPIFFE rule, Anthropic assumes its own URL by default, right?**

It doesn't. A Workload Identity Federation rule with no `audience` matcher accepts JWT-SVIDs (signed SPIFFE workload tokens) issued for any audience. That includes tokens your workload requested for relying parties unrelated to the Claude API.

Always require an audience in the rule's `match` block:

```json
"match": {
  "subject_prefix": "spiffe://prod.example.com/ns/inference/sa/worker",
  "audience": "https://api.anthropic.com"
}
```

Then request exactly that value when the token is fetched, either in your spiffe-helper configuration or in the SPIFFE Workload API call. With both sides matching, Anthropic rejects SVIDs that were issued for other relying parties.